**Java: can the two Anthropic artifacts be upgraded separately?**

*Our dependency bot wants to bump `com.anthropic:anthropic-java-google-cloud` and leave `com.anthropic:anthropic-java` where it is. Fine? And do we really need both?*

You need both, and they should move together. A Java project on Claude Models on Google Cloud (Anthropic managed) depends on `com.anthropic:anthropic-java` plus `com.anthropic:anthropic-java-google-cloud`, with both at the same latest version. Have the bot update them as a pair.

The construction code shows the arrangement: `GoogleCloudBackend`, from the package `com.anthropic.googlecloud.backends`, is plugged into the `AnthropicOkHttpClient` builder.

```java
var client = AnthropicOkHttpClient.builder()
    .backend(GoogleCloudBackend.fromEnv())
    .build();
```

The Google Cloud client support is in beta.